**We have an Admin API key sitting in our vault already. Since "admin" sounds like the more powerful one, can I use it for my chatbot's requests to Claude?**

It's the wrong kind of key for that job. Claude Platform has two kinds of API key, and they are split by purpose. An Admin API key manages an organization. A Developer API key calls Claude. Your chatbot sends requests to Claude, so it needs a Developer API key. Create one on the API keys page of the Claude Console (your role must allow it), then set it in the `ANTHROPIC_API_KEY` environment variable, where the Claude SDK and the CLI will find it. Keep the Admin API key for organization management.